A checkpoint in Anthropic's Access Transparency transparency log (beta, Compliance API) is a short text document that states three things: the log's origin (its fixed identifying string), its current size, and the root hash that commits to every leaf, where a leaf is one logged event. Anthropic publishes a checkpoint whenever the log grows. Each one carries a signature from one or more of the log's signing keys.